The `metrics` map on a `Variant` is reserved for summary-only metrics in a hillclimb/v2 `state.json`. A `Variant` is one compared version of the eval, and the optional map assigns a number to each metric id. Any entry whose metric also appears in `examples[].results` is ignored, because the report UI derives those numbers from the rows.

```ts
metrics?: { [metric_id]: number }
```

This per-variant map is separate from the required top-level `metrics` array, which defines what each example is graded on.